**I want to print how long a background shell command took. I've been reading `usage.duration_ms` on the task notification in my TypeScript Agent SDK app. Is that the right one?**

It isn't. `SDKTaskNotificationMessage`, the message reporting a background task's end, has two fields named `duration_ms`. For a shell command's run time, read the one that sits outside the `usage` object:

```typescript
if (message.type === "system" && message.subtype === "task_notification") {
  if (message.duration_ms !== undefined) {
    console.log(`Ran for ${message.duration_ms} ms`);
  }
}
```

Keep the `undefined` check. Claude Code leaves the field out whenever it couldn't time the command, for example when the command failed to start. The top-level `duration_ms` also requires Agent SDK v0.3.334 or later, so upgrade if your installed release is older.